Ahead of a client meeting, an associate on a coverage team wants a one-slide company summary that leans toward growth drivers, and he wonders when he gets to say so. The `/one-pager` command in the Investment Banking plugin, from Anthropic's anthropics/financial-services repository, gives him that opening in its third step. There Claude creates the profile by loading the plugin's strip profile skill:

```
skill: "strip-profile"
```

The first thing done under that skill is to clarify requirements. Claude confirms the single-slide (one-pager) format and asks the user about any specific focus areas. The associate's answer to that second question is where he names growth drivers as his priority. Researching the company data and creating the four-quadrant slide come after this clarification.